# Reference: reversing admin changes to Claude's Microsoft 365 connector

Each entry pairs an administrative change to Claude's Microsoft 365 connector with the way to undo it. "Tenant" means your organization in Microsoft Entra.

## Limited access

*The change:* an Entra administrator required assignment, so only chosen people or groups can connect.

*The reversal:* set **Assignment required?** to **No** for both **M365 MCP Server for Claude** and **M365 MCP Client for Claude**. Everyone in the tenant can then connect again.

## A revoked permission

*The change:* under **Enterprise applications > M365 MCP Server for Claude > Permissions**, an Entra administrator found a permission under **Microsoft Graph** on the **Admin consent** tab, chose **Revoke permission** from its menu, and confirmed. That step covers the tenant's approval only. People on the **User consent** tab keep their own grants until someone removes them with Microsoft Graph or PowerShell.

*The reversal:* open an admin consent link, or select **Grant admin consent**. Either route brings back every permission the connector requests. If three permissions were revoked and only one should return, the other two must be revoked a second time afterward.

## A removed connector

*The change:* on a Team or Enterprise plan, the connector was removed for all members. This is done at **Organization settings > Connectors** by opening the **Microsoft 365** row's menu, selecting an option such as **Remove from your organization** or **Remove from your team**, and confirming.

*The reversal:* add the connector again, then check the tool limits, which are the **Always allow**, **Always ask**, and **Blocked** settings on each tool.